A deployment check at an insurance-quote startup fails any Claude 4.5 model name that lacks eight trailing digits. The rule worked on the Claude API, but it blocks the team's new configuration for Claude Platform on AWS.

The rule needs a platform exception. Three platforms list Claude models from before the 4.6 generation under an ID that omits the snapshot date: Amazon Bedrock (`bedrock-mantle`), Claude Platform on AWS and Microsoft Foundry. A dateless name for an earlier model is therefore what the team should expect there.

The value to use is in each platform's own model table, so the team should copy it from the table for Claude Platform on AWS.

The date check can stay for the Claude API, with IDs like `claude-haiku-4-5-20251001`, and for Amazon Bedrock's `bedrock-runtime`, with IDs like `anthropic.claude-haiku-4-5-20251001-v1:0`.